# Design Note: From a One-Off Contract Extraction to a Scheduled Skill in Claude Cowork

**Context.** A finance team uses Claude Cowork to extract ASC 606 revenue recognition fields from executed contracts into an intake sheet and to list exceptions. Signed contracts come in all week, so the team wants the work to repeat without a new prompt each time.

**Refine the draft first.** Two practices improve the output. Adding "cite the section number for each extracted field" to the prompt puts the audit trail one click from each value. Placing a filled example sheet in the working folder gets Claude to reproduce its column order, naming and dropdown values exactly.

**Capture it as a skill.** There are two routes. The team can save the completed task as a skill of its own, or it can edit the Finance plugin's `/journal-entry` skill, which prepares month-end close journal entries with proper debits, credits and supporting documentation. A prompt such as "Make what we've done in this task so far into a skill, or edit the /journal-entry skill with my feedback." starts either one.

**Schedule it.** Ask Claude to set up a scheduled task, or open Scheduled in the sidebar. An example request:

```
Set up a scheduled task for every weekday at 5pm: run the contract-to-ledger skill on any executed contract added to Revenue/Intake since the last run, append to the intake sheet, and post the exception list to #revenue-ops.
```

The customized skill then watches the executed-contracts folder and processes new arrivals into intake.

**Share it.** The skill holds the field list, the policy memo and the definition of a standard deal. Giving it to every revenue accountant makes their extractions identical in method and produces a single exception list.